Oyelaran is wiring an internal tooling job at a hotel group, and the job has to change the catalog-wide install rule for the company's Plugins. He needs to tell the security team which kind of key to issue before they will provision anything.

For the Update Plugin Marketplace endpoint of the Plugins API, `POST /v1/organizations/plugin_marketplaces/{marketplace_id}`, the accepted credential is an Admin API key that has the `write:plugins` scope. His request to the security team should name both parts: the key type, Admin API key, and the scope, `write:plugins`. The job then passes the key in the `Authorization` header:

```bash
-H "Authorization: Bearer $ANTHROPIC_API_KEY"
```

The hotel group must be a Claude Enterprise organization, because the Plugins API is not offered to Claude Platform (Claude Console) organizations or to organizations with HIPAA readiness enabled.